The SFTP notice in a Claude Desktop SSH remote session tells the user that features depending on the host's SFTP service are unavailable. It reads something like "Image and document previews, file attachments, the Changes pane, and your computer's plugins are off." Its second sentence indicates which problem applies and so which fix to make. Once the problem is fixed, the user has to quit and reopen Claude Desktop and then start a new session.